A developer at a property management company runs a maintenance inbox where tenants describe problems. Many tenants skip the description and attach a photo of the leaking pipe, so staff type out what they see before passing the ticket to Claude.

That transcription step can go, because Claude reads both text and images in a Messages API request. The picture travels as a content block, which is one item in a message's `content` array. The block has `"type": "image"` and a `source` object that supplies the image, and it sits in a `user` message next to any text. In Python, for a photo held at a web address:

```python
messages = [{
    "role": "user",
    "content": [
        {"type": "image", "source": {"type": "url", "url": photo_url}},
        {"type": "text", "text": "Describe the problem in this photo."},
    ],
}]
```

The list is passed as the `messages` argument of `messages.create`.